**`not_enabled`, `reprice_unavailable` and `expired`: terminal reasons**

`not_enabled` and `reprice_unavailable` are fallback credit (beta) reasons on Claude Platform that mean the retry was served without a credit. They can appear under `strict` mode as well as `best_effort` mode, and the request has nothing that needs changing. `expired` is terminal in another way: the refusal's token is past its 5 minutes, or it is a single-use token that can't be used, and redemption is no longer possible.